# Code review: one message with an image, a document and a search result (Anthropic C# SDK)

The change under review builds a single user message for Claude from several kinds of content:

```csharp
new UserMessageParam
{
    Content = new List<ContentBlockParam>
    {
        new ImageBlockParam { Source = new UrlImageSource { Url = "https://example.com/chart.jpg" } },
        new DocumentBlockParam
        {
            Source = new PlainTextSource("The grass is green. The sky is blue."),
            Title = "My Document",
            Citations = new CitationsConfigParam { Enabled = true },
        },
        new SearchResultBlockParam
        {
            Source = "https://docs.example.com/api",
            Title = "API Reference",
            Content = [new() { Text = "Rate limit: 1000 requests per hour." }],
            Citations = new() { Enabled = true },
        },
        new TextBlockParam { Text = "What is the rate limit?" },
    },
}
```

**Image block.** `UrlImageSource` is right for a hosted chart. `ImageBlockParam.Source` has two other options if the image moves: `Base64ImageSource` for inline data and `FileImageSource` for a Files API id. A base64 image could be added beside the URL image without starting a second message.

**Document block.** The plain text is passed as a constructor argument to `PlainTextSource`, which is the correct shape. Citations, the references in Claude's reply to supplied material, are enabled on this block, and the block sits in the same list as the question.

**Search result block.** Note that `Source` here is a string, unlike the source objects on the image and the document. Its own `Content` is written with square brackets and a target-typed `new()`, and it carries its own `Citations` setting.

**Follow-up for the response handler.** References to the search result arrive as `CitationsSearchResultLocation`, so the code that switches on `citation.Value` needs a case for that type.